`if: always()` belongs on the lockfile commit step of a GitHub Actions job that runs `ant apply`, the `ant` CLI command that creates and updates Claude API resources from files. It makes the step run even after the apply step has failed. That matters because an apply that stops partway still records in `claude-lock.json` the resources it managed to create. The updated file should be committed to the default branch at the end of the job, whatever the outcome.

```yaml
- name: Apply
  run: ant apply --yes .
- name: Commit the lockfile
  if: always() # a partial apply still records what it created
```